**Why beta Files and Skills calls in PHP return generally available shapes**

A raw HTTP request carrying the `files-api-2025-04-14` or `skills-2025-10-02` header still gets the older beta shapes back. A call through the Anthropic PHP SDK's beta services does not, because those dated headers were dropped in version 0.45.0 on 2026-08-31. The responses now match what `$client->files` and `$client->skills` return, although the classes live under `Anthropic\Beta\…`. The two services affected are `$client->beta->files` and `$client->beta->skills`.

```php
// Same shape as $client->skills; no skills-2025-10-02 header
$skills = $client->beta->skills->list();
```